While wiring up a survey-builder assistant, a developer gives a Java class a `Map` field for free-form options and registers the class for Claude to call. The program crashes while the request is still being assembled. The cause is local tool schema validation in the Anthropic Java SDK. The class-based `addTool()` method, on the builder of the beta `MessageCreateParams` class, derives a JSON schema from the class and by default checks it. Anything the check disallows, such as `minimum` or a `Map` field, triggers an `IllegalArgumentException`.

```java
static class CreateSurvey {
    public Map<String, String> options;
}

// Throws IllegalArgumentException
MessageCreateParams.builder().addTool(CreateSurvey.class);
```

One remedy is to reshape the class so that it no longer has the `Map` field. The other is to pass `JsonSchemaLocalValidation.NO` as a second argument to `addTool()`, which leaves the check for that tool to the Claude API.